# Questions and Answers: Reconciliation Practices in Anthropic's Finance Plugin

*What does the reconciliation skill consider good practice?*
The skill, part of the finance plugin in Anthropic's knowledge-work-plugins repository, lists eight best practices for account reconciliation. In order, they are timeliness, completeness, documentation, segregation, follow-through, root cause analysis, standardization and retention.

*Does every account have to be reconciled each month?*
No. All balance sheet accounts should be reconciled on a defined frequency, but the frequency depends on materiality. The skill gives monthly for material accounts and quarterly for immaterial ones.

*Can the person who processes transactions in an account also reconcile it?*
The segregation practice says those should be two different people.

*What has to appear on a reconciliation?*
Four things are expected each time: the preparer, the reviewer, the date, and a clear explanation of all reconciling items. A reconciling item is a difference identified between the general ledger and the subledger, bank statement or third-party data it is compared with.

*How does a team notice that open balances are building up?*
The skill recommends tracking reconciling item totals over time. Total outstanding items are compared with the prior period. A flag is raised when the total exceeds the materiality threshold, and also when the number of items grows period over period. Items that show up every period are identified as well, because they may point to a process issue.

*Does the skill replace professional review?*
It does not. It offers no financial advice, and reconciliations should be reviewed by qualified financial professionals before sign-off.